**I always thought of retrieval as a knowledge thing. Someone listed it as a way to make Claude more consistent. Is that right, and what else belongs on that list?**

It is right: grounding answers in retrieval counts among the prompting techniques for making Claude's outputs more consistent. Three others sit beside it:

- **Constraining with examples:** show samples of the output you want, which is more effective than abstract instructions.
- **Specifying an exact format:** define it in JSON, XML or a custom template.
- **Prefilling the response:** start the `Assistant` turn with your format. Claude 4.6 and later models and Claude Mythos Preview do not support this.

For JSON that follows a schema, use structured outputs instead, unless a schema is too restrictive for your case.